**Fields of an `active` CMEK region status**

An `active` CMEK (customer-managed encryption key) status in the Claude API's beta Google-managed project data controls means the key passed validation and the region applies it for Claude on Google Cloud's Agent Platform. `error` says why Google Cloud KMS refused the region's latest use of the key. It is `null` when there is no refusal to report, but a `null` does not mean that the key works. `last_checked_at` is when the region last got a successful answer from Google Cloud KMS for the key, or `null` with none to report. `validated_at` is when the status last became `active`.